**Q: A coworker told me you can point Datadog at a Claude Code routine and have a draft fix ready before on-call even looks. Did she get that right?**

She did. Anthropic listed this as alert triage, one of the patterns it reported among early users when it introduced Claude Code routines in research preview on April 14, 2026. It uses an API routine, a Claude Code automation that is triggered by API calls and has its own endpoint and auth token. You point Datadog at the routine's endpoint. Claude pulls the trace, correlates it with recent deployments and has a draft fix waiting before on-call opens the page. The output in this pattern is a draft fix.